**How do I turn on prompt caching when using the OpenAI SDK with Claude? I reuse a long system prompt in every call.**

You can't enable it on that route. Prompt caching is unsupported in Claude's OpenAI SDK compatibility layer, which is the layer that lets an official OpenAI SDK call Claude after you change the base URL, key and model name. To cache your long system prompt, send those requests through the native Claude API. The compatibility layer exists mainly for testing and comparing models, while the native API provides the complete feature set, with prompt caching as part of it.